**Skills as operational knowledge**

In Claude Code, a skill is a folder with a `SKILL.md` file of instructions, and it is how an organization makes its institutional knowledge operational. Four properties give it that role. The instructions are explicit, they are version controlled, they are applied broadly, and they are updated centrally when policy changes. A security standard or an API design convention written as a skill becomes something Claude can apply while code is being written.